**Q: I assumed I'd have to re-explain our cost centers and who counts as a contractor every single month-end. Is that how Claude Cowork works for headcount reconciliation?**

That repetition is avoidable. Create a project from your headcount folder in Claude Cowork, and the cost-center map and your FTE-vs-contractor rules (how you tell a full-time-equivalent employee from a contractor) stay attached every month. The headcount folder is the one holding your Workday export, headcount plan and payroll register, which you give Claude access to in the Claude desktop app. Both items bear directly on the reconciliation, since records are matched by cost center and contractors miscoded as FTE are one of the differences Claude is asked to list.